`coverage.severityLowered` is a field in the Claude Security plugin for Claude Code that names every finding whose severity was reduced, giving both ratings. A reduction happens when the verification panel's confirming voters rate a finding lower than the researchers who reported it; the workflow has already applied it, so the severity in `findings.json` is final. The plugin's report spec tells the report writer to state the change in that finding's **Verification.** line and not to restore the originally reported severity.